**Aren't Amazon Bedrock and Claude Platform on AWS the same call?**

*Both use my AWS credentials, so I assumed one token counting script would work unchanged for either. What would I have to edit?*

They share AWS SigV4 signing, but the `count_tokens` requests differ in several places:

| | Amazon Bedrock | Claude Platform on AWS |
|---|---|---|
| Host | `bedrock-mantle.$AWS_REGION.api.aws` | `aws-external-anthropic.$AWS_REGION.api.aws` |
| Signing name | `bedrock-mantle` | `aws-external-anthropic` |
| Path | `/anthropic/v1/messages/count_tokens` | `/v1/messages/count_tokens` |
| Model ID | `anthropic.claude-opus-5-5` | `claude-opus-5-5` |

The Claude Platform on AWS call also adds an `anthropic-workspace-id` header. The signing name is the last part of curl's `--aws-sigv4` value, as in `"aws:amz:$AWS_REGION:bedrock-mantle"`. Both calls use the same `--user` credentials, `x-amz-security-token` header and `anthropic-version: 2026-10-21` header.